The indicators in Claude Code's footer can be reached by keyboard. By default, Enter opens the selected item through `footer:openSelected`, and Escape clears the selection through `footer:clearSelection`. Sideways movement uses Left (`footer:previous`) and Right (`footer:next`). Down or Ctrl+N moves down with `footer:down`. Up or Ctrl+P moves up with `footer:up`, which deselects once you are at the top. To remap any of them in `~/.claude/keybindings.json`, use the `Footer` context.